# Cleanup checklist for Claude Desktop managed settings, late December 2026

Use this list to bring the names and status notes in an existing Claude Desktop configuration up to date.

**☐ Find the oldest version in the fleet before renaming anything.** Four settings have two names:

| Old name | New name |
| - | - |
| `coworkEgressAllowedHosts` | `allowedEgressHosts` |
| `coworkSessionRetentionDays` | `taskSessionRetentionDays` |
| `coworkVmDiskSizeGB` | `workspaceVmDiskSizeGB` |
| `coworkVmIpv6Enabled` | `workspaceVmIpv6Enabled` |

Version 19.56994.1 (2026-12-22) switched the settings reference, the policy templates, and the Setup window's macOS and Windows exports to the new names. From 19.28495.0 on, either name works. A version before that understands only the old names, and on Linux it can refuse an entire settings file that contains a new one.

**☐ Move from `chatAdvancedFileAnalysisEnabled` to `desktopHome`.** The removal in v19.56994.1 was marked as breaking. Since December 17, 2026, versions from 4.16336.0 on have ignored the removed setting.

**☐ Drop the beta label from twelve settings.** Version 19.28495.1 (2026-12-15) took them out of beta and left their defaults unchanged:

- SSH and remote files: `sshHostAllowlist`, `sshConfigs`, `sshClientPath`, `sshTransport`, `sshHostSandboxUnavailable`, `remoteFileDownloads`, `sshHostProgramsPreinstalled`
- Artifacts: `artifactsEnabled`, `artifactsDesignEnabled`, `artifactsSlidesEnabled`, `artifactsDesignSystemsEnabled`, `artifactsDesignSystemPlugins`

**☐ Recheck what `disableConfigDeprecationWarnings` hides.** With v19.39161.1 (2026-12-17), it began hiding the new warnings about older servers and SSH methods as well. It does not hide the final reminder, which shows in the 24 hours before Claude may stop supporting them.